A restaurant group's IT administrator notices that the stored supplier list has changed. He wants to know when it happened and who did it, but the record he is looking at shows dates and no author.

The supplier list is a memory, a text document in a Claude API memory store (beta). Every memory object has two timestamps in RFC 3339 format: `created_at` for when it was created and `updated_at` for when it last changed.

```json
{
  "created_at": "2019-12-27T18:11:19.117Z",
  "updated_at": "2019-12-27T18:11:19.117Z",
  "memory_version_id": "memver_..."
}
```

The `updated_at` value answers the question of when. The author is recorded one step away. The `memory_version_id` field references the memory version that holds the current content, and the `created_by` field on that version shows who made the change. The administrator reads `memory_version_id`, looks at that version, and checks its `created_by`.